The customize skill in Anthropic's legal-clinic plugin has a guardrail titled "Never delete a section," which applies to the clinic profile, the clinic's saved configuration. If a user wants to "drop" a practice area, Claude is told to offer marking it `[Archived]` instead. Claude also explains what archiving does: case history stays accessible, while the template is hidden from `/client-intake` routing.